`schedule.cron.expression` is a String in the `anthropic_beta_deployment` resource of the Anthropic Terraform provider that states when the deployed agent's scheduled runs occur. It is a 5-field POSIX cron expression whose fields are, in order, minute, hour, day-of-month, month and day-of-week. The day-of-week field runs 0-7, and 0 and 7 both mean Sunday. For example, "0 9 * * 1-5" means weekdays at 9am.

```terraform
cron = {
  expression = "0 9 * * 1-5"
  timezone   = "America/Los_Angeles"
}
```